Class balance is the check in Claude Platform's eval health checklist that applies to classification-style evals, where the model assigns a label to each case. It has an inspection step and a reporting step. First, look at how the labels are distributed across the case set. Then report the majority-class baseline, the score earned by always answering with the most common label, next to the model scores.